Can an admin recover a forgotten secret by listing or retrieving the set of access that holds it? Not through the Claude Tag API, which is in beta and limited to Claude Enterprise organizations. Reading a Bundle (a named set of access for Claude in Slack) returns fields such as `display_name`, `description`, and `instructions`. The secrets of a Bundle's credentials are unreadable: no endpoint gives one out.